**Q: How many bots can PR Steward cover per repo? And should `claude[bot]` go in the list too?**

One repository can list up to 20 bots for PR Steward, the Claude Code feature that pushes fixes to pull requests. A bot here means another service's account whose login ends in `[bot]`, such as `renovate[bot]` or `dependabot[bot]`. The list is the `bot_authors` key in `.claude/skills/steward/SKILL.md` on the default branch of a github.com repository.

Leave `claude[bot]` out. PR Steward doesn't just skip that one entry: it rejects the whole list when the account appears in it, and that includes the entries for your other bots. List a bot only if you trust its pull requests as much as those of a teammate with write access.